**One application, two redirect URIs**

A redirect URI registered for Claude Desktop won't carry a sign-in from Claude Code in the terminal in three cases: identity provider sign-in to a gateway, identity provider sign-in to an Amazon Bedrock proxy, and in-app Workforce Identity sign-in. An organization that manages Claude Code from the Enterprise Admin Console and uses one of these opens the application it registered for that sign-in in Claude Desktop, keeps the existing URI, and adds a second one beside it. That second address is the terminal's redirect URI.